**I don't have any special fonts on my system. I assume Anthropic's `brand-guidelines` skill won't work until I install them?**

It works without them. The `brand-guidelines` skill, shown in Anthropic's November 19, 2025 article "How to create Skills", states that no font installation is required and that it works with existing system fonts. Its preferred typefaces are Poppins for headings, meaning text of 24pt and larger, and Lora for body text, and it uses them when they are installed on the system. If they are unavailable, it falls back automatically to Arial for headings and Georgia for body text. The skill still recommends pre-installing Poppins and Lora in your environment for the best results.